**Q: Looking at the client-side Video SDK tracker in the Zoom plugin's billing guide. My reading is that the usage numbers get sent to my own backend, not to a Zoom endpoint. Correct?**

Correct. The JavaScript `UsageTracker` in the "Minutes Calculation for Billing" guide (partner-built Zoom plugin, anthropics/knowledge-work-plugins) has an async `reportUsage()` method, and its comment says to send the data to your backend periodically. The method calls `calculateUsage()`, which produces `sessionDuration`, `totalParticipantMinutes` and `participantCount`, and POSTs that object as JSON to `/api/usage`.

```javascript
// Send to your backend periodically
async reportUsage() {
  const usage = this.calculateUsage();
  await fetch('/api/usage', {
    method: 'POST',
    headers: { 'Content-Type': 'application/json' },
    body: JSON.stringify(usage)
  });
}
```